A 41% lower model cost at matched accuracy is the result one customer reported after migrating a demanding agent to Claude Managed Agents for Amazon Bedrock. By the customer's account, quoted by Anthropic when it announced the public preview, the move took a few days, all tools previously built on AWS were retained, and each session left a trail in AWS CloudTrail. The agent in question is named Discovery.